**Decision guide: which organization-wide resources can the Anthropic Rust SDK change?**

An admin tool built on the Anthropic Rust SDK (anthropic-sdk-rust) has to decide which screens get an edit button. The answer follows from the methods that each `client.organization()` resource offers. Types below are what awaiting the call returns.

**To show the organization's rate limits,** use `client.organization().rate_limits().list(RateLimitListParams)`. It requests `GET /v1/organizations/rate_limits` and produces `Page<OrganizationRateLimit>`. Since `list` is that resource's sole method, the screen is view-only.

**To change a rate limit on a workspace,** switch to `client.organization().workspaces().rate_limits()`. This separate resource has `list` and `update`.

**To show effective spend limits,** call `client.organization().spend_limits().effective().list(EffectiveListParams)`. The request is `GET /v1/organizations/spend_limits/effective`, and each item in the result is a `SpendSummary`, delivered as `Page<SpendSummary>`. The `effective()` resource has no other method.

**To show activity,** pick one of the sub-resources of `client.organization().analytics()`: `summaries()`, `users()`, `connectors()`, `plugins()`, `skills()`, `artifacts()` or `apps().chat().projects()`. None of them writes anything. Each has just `list`, a `GET` under `/v1/organizations/analytics/` that answers with a `Page`.

**To view or edit compliance settings,** use `client.organization().compliance_settings()`. Reading is `retrieve(ComplianceSettingRetrieveParams)`, and writing is `update(ComplianceSettingUpdateParams)`. They share the path `/v1/organizations/compliance_settings`, with `GET` for the first and `POST` for the second, and each returns `OrganizationComplianceSettings`. The path carries no ID, and the resource has no `list`, so the screen shows one settings value instead of a page of rows.